The `data-ref` class marks reference links in the S&P Global earnings-preview-beta report template (anthropics/financial-services). A number in the report is wrapped in an anchor that points to a numbered appendix entry:

```html
<a href="#ref-N" class="data-ref">$[XX.X]B</a>
```

The appendix tells readers: "Every claim in this report is hyperlinked to its entry below." Its table has the columns Ref, Fact, Value and Source & Derivation, and its rows are grouped under headings such as Quarterly Financials and Valuation.